A tattoo-studio booking platform has aftercare guidance spread over one instruction sheet, two reference tables and a sample message. The developer needs to turn the lot into something an agent can be given by ID.

Claude Managed Agents (beta) calls this a custom skill: expertise that you author and upload to your own workspace. Its shape is a directory containing a `SKILL.md` file plus any supporting files, so the instructions go in `SKILL.md` and the tables and sample sit beside it. The upload can be a zip archive or the individual files.

The bundle goes directly to the Skills API and does not pass through the Files API. Creating the skill returns a `skill_*` ID, which the developer then places in `skill_id`, with `type` set to `"custom"`, in the agent's `skills` array. Amazon Bedrock agents skip this upload and get skills from folders.